**`BetaManagedAgentsBedrockSessionListItemUsage`**

`BetaManagedAgentsBedrockSessionListItemUsage` is an object in the beta Claude Managed Agents API for Amazon Bedrock. It gives the cumulative token usage for a `session` as shown in the list of sessions, and it is limited to the input and output token counts. The other counts are available by retrieving the session itself.

```
GET /anthropic/v1/sessions/{session_id}
```